**Q: Do any Claude 4 generation models work with the browser toolset in the TypeScript SDK? And are there several Haiku versions to choose from?**

Each question has a one-model answer. Claude Opus 4.8 is the sole Claude 4 series model listed for the beta browser and computer use SDK toolsets, the Python and TypeScript classes that let Claude operate a browser or desktop. Claude Haiku 5.5 is the sole Haiku model listed. Both have full platform coverage through the Messages API: the Claude API, Claude Models on Google Cloud (Anthropic managed and Google managed), Amazon Bedrock, Claude Platform on AWS, and Microsoft Foundry hosted on Anthropic or on Azure.